# Troubleshooting: a link to an MCP extension specification stopped working

**Symptom.** A GitHub link into an MCP extension repository such as `ext-tasks`, `ext-skills` or `ext-auth` no longer finds the specification, although the repository itself opens normally.

**Cause.** SEP-3392 (Extension Lifecycle, created 2026-09-25) records an extension's maturity stage in a directory and leaves the repository name alone. That choice lets one repository hold work at several stages and keeps package names and module paths intact. Its known cost is that GitHub does not redirect a moved path, so a link to the old location on the default branch breaks.

**Where to look.**

- *Dated snapshots and drafts.* Those that sat directly under `specification/`, as in `ext-apps` and `ext-tasks`, belong under the extension's own directory. A Tasks snapshot, for example, has the path `specification/beta/tasks/2026-07-28/`.
- *`ext-skills`.* Its former `specification/stable/` directory used "stable" to mean the released revision, not the Stable stage. The extension was classified as Beta, so its specification goes to `specification/beta/`.
- *`ext-auth`.* Its `specification/stable/` and `specification/draft/` directories held different extensions. Both were classified as Stable and both go under `specification/stable/`, each with a `draft/` directory of its own.

**Fix.** Update the link to the new path, or choose a target that survives moves. A link to a tag or a commit does not break. For a general reference, use the extensions page on the MCP website, which is the stable entry point.

**What needs no change.** Repository URLs and extension identifiers are the same as before, and the SEP changed no message on the wire.